The HealthEx plugin, which connects Claude to a user's health records, provides nine tools. Its listing in the Claude marketplace gives them in this order:

```
get_health_records
get_medications
get_lab_results
get_vitals
get_allergies
get_immunizations
get_conditions
get_care_plan
search_health_data
```

Eight of the names begin with `get_`, and each of those ends with a kind of health information, such as medications, vitals or a care plan. The last tool, `search_health_data`, is the only one whose name begins with `search_`.